**`product_surface` values on local sessions**

`product_surface` (string or `null`) names the product behind a local session, one run on a Claude Enterprise user's machine and returned by the Compliance API. Coverage of some products is in beta. The field is `null` if the product was not recorded. Otherwise it is one of these:

- `cowork`, `claude_code`, `claude_science`
- `claude_in_chrome` (the browser extension's built-in chat)
- `office_agents/excel`, `office_agents/powerpoint`, `office_agents/word`, `office_agents/outlook`
- `office_agents/google_docs`, `office_agents/google_sheets`, `office_agents/google_slides`
- `office_agents`, for Claude for Microsoft 365 or a Google add-in whose app was not recorded